**Registering the LLM, embedding model and chunk size**

A chunk size of 512, Claude Opus 5.5 as the language model and a HuggingFace model for embeddings make up the LlamaIndex configuration in the Claude Cookbook's Python notebook on `RouterQueryEngine`, published March 1, 2024. All three values are recorded in one place before any document is loaded or indexed. That place is the `Settings` object of `llama_index.core`, through its `llm`, `embed_model` and `chunk_size` attributes.

```python
from llama_index.embeddings.huggingface import HuggingFaceEmbedding
from llama_index.llms.anthropic import Anthropic
from llama_index.core import Settings

llm = Anthropic(model="claude-opus-5-5")
embed_model = HuggingFaceEmbedding(model_name="BAAI/bge-base-en-v1.5")
Settings.llm = llm
Settings.embed_model = embed_model
Settings.chunk_size = 512
```